Bookings at a pet-grooming salon stall when its scheduling assistant's Claude API calls come back with status 400 and this text:

```text
Customer-managed encryption key is disabled or revoked. Re-enable the key to restore access.
```

The message belongs to the error `cmek_key_disabled`. It arises with customer-managed encryption keys (CMEK) when the company's key management service refuses Anthropic's call, so the place to look is the key and its permissions.

The causes have an order. The developer first checks whether the key is disabled. If it is enabled, he checks whether Anthropic's access to it was removed, comparing against the access shown on the setup page for his provider. On AWS KMS, two key-policy and IP causes follow those. Once the cause is fixed, two limits apply when access returns, which he should review before declaring the incident over.